A small nightly script at a property management firm summarizes maintenance tickets. It shares start-up code with the main application, which registers a global tracer provider for OpenTelemetry. Priya, who wrote the script, found that the team's trace viewer was filling with entries for its Anthropic calls, and she wanted them gone through a change in her own code.

The entries come from the native OpenTelemetry tracing that version 0.1.0 (2026-10-14) added to the google-cloud-sdk package in Anthropic's TypeScript SDK. When an app registers a global tracer provider, the SDK creates spans with it, and they are exported alongside the app's other traces. To disable this in code, Priya passes one option to the client:

```ts
openTelemetry: false
```

Setting `ANTHROPIC_OPEN_TELEMETRY=false` is the other way to disable the tracing, but the client option suits her because the script is the part she edits.